**What fields come back from the PayPal connector in the month-end-prep skill?**

The Payment Processor Settlements Reference in the month-end-prep skill, part of Anthropic's Small Business plugin, says the PayPal connector returns a Transaction History or Settlement report. Its key fields include these:

- `transaction_info.transaction_id` is the PayPal transaction ID.
- `transaction_info.transaction_initiation_date` records when the transaction occurred.
- `transaction_info.transaction_amount.value` is the gross amount, where a positive value means money in.
- `transaction_info.fee_amount.value` is the PayPal fee, given as a negative number.
- `payer_info.email_address` is the customer's email, which the reference calls useful for matching.

The transaction amount is gross, so PayPal's fee appears in its own field.